**Worked example: restricting API keys with a Claude Console IP allowlist**

Consider an organization on an API account whose requests to Claude come from a known set of network addresses. It wants its API keys to work only from those addresses. Anthropic announced the tool for this on November 5, 2026: a self-serve IP allowlist in the Claude Console, in beta for Enterprise and API account types. An IP allowlist is the set of addresses from which requests to covered services are accepted.

**Step 1: Collect the addresses.** The team gathers the addresses that its requests come from. Some are IPv4 and some are IPv6, and the allowlist accepts both. Where many addresses sit in one block, the team can use a CIDR range, a notation for a block of addresses, which the list also accepts.

**Step 2: Check the count.** Anthropic caps the list at 1,000 per organization, so the team confirms that its addresses and ranges fit within that number.

**Step 3: Set up the list.** The IP allowlist is on the Security page of the Claude Console, and the team adds its addresses and ranges there.

**Step 4: Cover the gap in time.** The allowlist governs where a key works, but it places no limit on how long the key works. Following Anthropic's recommendation, the team pairs the list with a short key expiration. Workload Identity Federation is the alternative pairing that Anthropic names.